**I assume the earnings command in anthropics/financial-services just trusts whatever earnings numbers turn up first. Right?**

No. The earnings command in the equity-research plugin of Anthropic's anthropics/financial-services repository has a timeliness step marked **CRITICAL** that must happen before proceeding. Claude is told to do three things: search for "[Company] latest earnings results [current year]", verify that the earnings release is within the last 3 months, and confirm that the date of the earnings call transcript matches the date of the release. Should the data prove stale, the command directs Claude to inform the user and search for the latest results. The pre-delivery checklist repeats the point with the item "Earnings data is from latest quarter (not stale)".